A small business owner who wants to put AI tools to work in running the company has a course aimed at that goal. Its opening lesson explains why skill with AI matters to owners of small firms and has them identify their objectives for adding AI to their operations. The course is offered by Claude Academy under the title "AI Fluency for small businesses".